**`billing:attribution` and the scope it supersedes**

`billing:attribution` is the current billing scope in Claude Platform OAuth (beta). It produces a connection through which an app bills a customer's Claude organization for the Claude API requests that the customer directs the app to make. The `scope` parameter of the authorization request takes it in one of two forms:

```
billing:attribution
billing:attribution offline_access
```

The second form adds a refresh token. `org:billing_attribution` is deprecated in favor of `billing:attribution`.